The new projects experience in Claude defines a project as one ongoing conversation in which Claude coordinates related work and starts a thread for each task. A classic project is different: it bundles chats. The Claude Enterprise Analytics API keeps the two kinds on separate endpoints, with different ID prefixes:

```
New projects experience:  /v1/organizations/analytics/projects            (chan_)
Classic projects:         /v1/organizations/analytics/apps/chat/projects  (claude_proj_)
```

The classic endpoint reports classic projects only.